"No silent supplement" is a rule in the launch-review skill of the product-legal plugin, part of Anthropic's claude-for-legal GitHub repository. It applies when a query to the configured legal research tool (Westlaw, CourtListener, regulator sites or a firm platform) returns few or no results for a regime, an enforcement precedent or regulator guidance. In that case the skill tells Claude to report what was found and stop. Claude is not to fill the gap from web search or from model knowledge without asking the user first.